A solar equipment salesman hangs up after a long conversation with a buyer. He has a page of rough notes, a follow-up to write, teammates to brief and records to bring up to date. With Anthropic's sales plugin from the knowledge-work-plugins repository, he runs one skill:

```
/sales:call-summary
```

He then pastes his notes or a transcript. If his call recorder is connected, he can name the call instead. He gets four things back: a summary, a follow-up email draft, a team summary and proposed updates to the CRM, the system that stores his deal records.

The email is a draft and the updates are proposals. According to the plugin's README, nothing is written to the CRM or sent until the user says so, which lets him review each item first.